Rogo, the finance AI platform, embeds an entire team of former bankers, investors, and research analysts alongside its AI researchers and engineers. According to Head of Product Strib Walker, the aim is to close the gap between output that looks right and output that actually is right. The two groups work together on model evaluation, prompting, artifact pipelines, and workflow design, mapping how work is done on the desk onto what frontier models like Claude can do.